# Questions about model choice and speed on the Claude API

**Is a smaller model always faster?**
No. A smaller model writes output faster, but it can finish later if it has to write more. Moving to one suits jobs that need little reasoning, on the condition that the amount of writing does not grow.

**How can Opus 5.5 produce output faster?**
Turn on fast mode, which speeds up output once it starts.

**Where does the time usually go?**
Into output. Ask for less of it, since a briefer answer often means briefer thinking. When the reasoning must be deep and the answer short, use structured outputs and choose effort separately.

**Can a cheaper model start responding as quickly as Opus 5.5?**
It did in the phone line eval of the Claude Cookbook on latency optimization (November 2, 2026), which used a synthetic workload. Sonnet 5.5 at medium effort, with long results returned in bigger pages, had a p90 time to first token of 0.65 seconds, equal to Opus 5.5 at low effort with fast mode. It cost roughly a quarter as much and scored 95.9% accuracy. The trade-off was the finish: its p90 time to last token, the wait for the entire response, was 5.1 seconds longer.

**Will those numbers repeat?**
Probably not exactly, because latency is nondeterministic. In that cookbook, results between models moved from round to round. Whether a change made things faster or slower is more reliable than by how much, and while extra trials cut the noise, they can become cost-prohibitive.